Payday is close at a cleaning company, and the owner wants wages lined up. QuickBooks shows her full team in one place and says in another that the company is not ready to pay.

Trap 7 of the QuickBooks report traps file in Anthropic's Small Business plugin tells skills what to do:

1. Read both `qbo_payroll_get_employees` and `qbo_payroll_get_company_payroll_readiness`.
2. Take the roster from the employee list, because it is the call that returned rows.
3. Never stage a payroll run while readiness says not ready, whatever the list says.
4. Give the owner both answers in one line, so the contradiction is on record.
5. Raise it with the connector rather than work around it.

She would therefore get her roster and a plain statement of the disagreement, but no staged run while `run_payroll_ready` is `false`.